**`Shift+Tab` announcements in Claude Code's screen reader mode**

`Shift+Tab` cycles through permission modes in Claude Code. In screen reader mode, the opt-in plain-text interface, Claude Code announces the permission mode you land on, for example `[plan mode on]` or `[accept edits on]`. The announcement is printed one time and isn't repeated on later redraws. A mode change made with a command, such as entering plan mode with `/plan`, gets no announcement.